After drafting his fourth demand letter of the month, a solo practitioner types, "is there a community skill for this?" He doesn't know the name of any command and simply wants to hear whether other lawyers have shared a tool for the work.

That sentence is one of the triggers for related-skills-surfacer, a skill in the legal-builder-hub plugin of Anthropic's claude-for-legal repository that suggests community-built legal skills. Its description says to use it when the user says "is there a community skill for this" or "what else is out there", or asks for skill recommendations. The description adds that it also runs passively as part of other plugins' workflows. That passive route depends on a Stop hook in each sibling plugin, which is not wired by default, so the practitioner's direct question is the way to reach it without that setup.